An update tool is of no use in a test server if the read that follows can never observe the change. That is the situation for a stateless handler built per request on the 2026-07-28 revision of the Model Context Protocol, where the mutated instance is thrown away. For this reason the MCP Inspector's modern subscriptions config leaves out `update_resource`, while the legacy counterpart includes it. The config without the tool is `test-servers/configs/subscriptions-modern-http.json`.